After training, `integrate_cross_system` in the scvi-tools skill's sysVI reference (bio-research plugin, `anthropics/knowledge-work-plugins`) extracts the model's latent representation and stores it in `adata.obsm["X_integrated"]`. The function, which integrates datasets from different technological systems, next computes neighbors on that representation. It finishes with UMAP and Leiden clustering before returning the AnnData and the model.

```python
adata.obsm["X_integrated"] = model.get_latent_representation()

sc.pp.neighbors(adata, use_rep="X_integrated")
sc.tl.umap(adata)
sc.tl.leiden(adata)
```